**Finding config types and error enums in Zoom's React Native Video SDK**

Error, status, permission and resolution values in the Zoom Video SDK for React Native are covered by enums, according to the module map in the partner-built Zoom plugin's `video-sdk` skill. Listed alongside those enums are the config types for join and init, as well as an event enum/type map. Someone looking for any of these definitions in that map, which is part of the anthropics/knowledge-work-plugins repository on GitHub, should skip past the core wrapper and the helpers to the area titled "Types and enums".